Two questions follow any table of designed protein binders: does the binding claim survive independent checks, and can the molecule be developed? Eleven checks address the first, running from out-of-objective re-prediction (A1), monomer refold, controls, a consensus rule, a function/epitope test, a specificity panel, binding-dead mutants, self-association, native context and pose persistence to physics-lite interface metrics (A11). Ten CPU-run items, B1–B10, address the second. These are Part A, the binding-validation gauntlet, and Part B, the developability profile, of the binder-gauntlet skill that Anthropic publishes in the anthropics/life-sciences repository on GitHub.